To see when a group membership was created or last updated, read the timestamps that the Claude API includes with each member from `GET /v1/compliance/groups/{group_id}/members`. They are RFC 3339 date-time strings such as `2025-03-14T09:05:17.456789Z`, and parsing code has to allow for null in both. These times describe the membership. In the List Compliance Group Members response, the creation time is `created_at` and the last-update time is `updated_at`.